A greeting-card app offers a "quick mode" that switches the model's reasoning off. It worked on Claude Sonnet 5, but after the developer pointed the app at Claude Sonnet 5.6, every quick-mode request failed with a 400 error.

Quick mode sends this Messages API field:

```json
"thinking": {"type": "disabled"}
```

Sonnet 5.6 rejects it. So do Claude Fable 5.2, Mythos 5.2, Opus 5.6, Opus 5.5, Sonnet 5.5, Fable 5.1, Mythos 5.1, Fable 5, Mythos 5, and Mythos Preview. On Sonnet 5.6, remove the field or send `{"type": "adaptive"}`, and Claude decides whether and how much to think. If quick mode exists to cut cost or latency, lower the effort at `output_config.effort`, which scales down the whole response, thinking included.